**Decision guide: start from the model family you want for browser use**

When a project has already settled on a Claude model, the next question is where that model can run the browser use tool, the client toolset through which Claude operates webpages in your own browser. This guide covers Messages API access on three platforms: Amazon Bedrock (bedrock-runtime), Claude Platform on AWS, and Microsoft Foundry (hosted on Azure).

**If you want Claude Haiku or Claude Sonnet,** any of the three works. Claude Haiku 5.5, Claude Sonnet 5.6, Claude Sonnet 5.5, and Claude Sonnet 5 are supported on each.

**If you want Claude Opus,** the version decides. Claude Opus 5.5, Claude Opus 5, and Claude Opus 4.8 are supported on all three. Claude Opus 5.6 is supported on bedrock-runtime and on Claude Platform on AWS, but Microsoft Foundry (hosted on Azure) does not list it.

**If you want Claude Fable,** pick bedrock-runtime or Claude Platform on AWS. Both support Claude Fable 5.2, Claude Fable 5.1, and Claude Fable 5. Foundry hosted on Azure lists no Fable model.

**If you want Claude Mythos,** bedrock-runtime is the only one of the three with any listed, namely Claude Mythos 5.2 and Claude Mythos 5.1.

Added up, bedrock-runtime supports thirteen models, Claude Platform on AWS supports eleven (three Fable, four Opus, three Sonnet, one Haiku), and Microsoft Foundry (hosted on Azure) supports seven (three Opus, three Sonnet, one Haiku). Microsoft Foundry (hosted on Anthropic) is a different offering with its own, longer list, so the Azure-hosted limits described here should not be applied to it.